# Code review: a script that removes a service account from a workspace

The script under review calls the Claude API's beta Delete Service Account Workspace Member endpoint:

```bash
status=$(curl -s -o response.json -w '%{http_code}' \
    https://api.anthropic.com/v1/organizations/workspaces/$WORKSPACE_ID/service_accounts/$SERVICE_ACCOUNT_ID \
    -X DELETE \
    -H 'anthropic-version: 2026-10-21' \
    -H "Authorization: Bearer $ANTHROPIC_API_KEY")

if [ "$status" = "200" ]; then
  echo "Access revoked"
fi
```

**The request shape is correct.** The URL, the `-X DELETE` method, the `anthropic-version: 2026-10-21` header and the bearer-style `Authorization` header all match the standard curl pattern for this endpoint.

**Add a comment about the credential.** A future maintainer who sees `ANTHROPIC_API_KEY` may supply an Admin API key, which this endpoint refuses. The bearer value must be an OAuth access token with the `org:admin` scope.

**"Access revoked" overstates the result.** When `$WORKSPACE_ID` is the default workspace and the service account holds the implicit membership there (membership with no explicit row behind it), the call returns 200 and does nothing. The message should say that the delete request succeeded, or the script should handle the default workspace separately.

**Do not try to settle that question from the response body.** On success, `response.json` has three fields: `type`, set to `service_account_workspace_member_deleted`, plus `service_account_id` and `workspace_id`. The two IDs repeat what the delete request named, so they are useful for logging but do not distinguish a removal from the no-op. They are tagged IDs, `svac_...` for the service account and `wrkspc_...` for the workspace.

**Reruns are safe.** Removal is idempotent, so a second run after the membership is gone also gets 200. No "already removed" branch is needed.